# Rollout questions and answers: Claude Desktop on Claude for Government

**Do we need to request API keys before we deploy?**
No. Claude for Government doesn't issue API keys for model requests. Pointing Claude Desktop at an LLM gateway (an intermediary server for model traffic) run by your agency isn't supported either.

**We are adding a connector with a bearer header. Where does that value end up?**
An administrator types the header on the Config page, and every user's desktop receives it.

**Can members bring their own tools on day one?**
Three Config page switches govern this, and all start off:

- **Let members add their own connectors** determines whether end users may add local MCP (Model Context Protocol) servers under **Settings**, then **Developer**. Such servers run as programs under the user's account, outside the sandbox virtual machine and outside the Code session sandbox.
- **Let members add plugin marketplaces**
- **Let members add their own plugins**

**Does the app version matter for those switches?**
It matters for the two plugin switches, which require Claude Desktop 1.37937.0 or later. Older installations still let members add marketplaces and plugins.

**What will the service learn about our installations?**
For each user, the Claude for Government service records three things: app version, operating system, and installer type. Counts are logged by organization, which lets Anthropic identify the organizations that an update could affect. When the app reports configuration profile settings, the service tallies their names and leaves out the values.